A hobbyist building a writing assistant keeps a hard-coded array of model names for the dropdown in his settings screen, and he edits it by hand. The rest of his code already goes through the beta side of the Anthropic TypeScript SDK, and he wants the dropdown filled from there too.

The beta Models methods under `client.beta.models` cover both the full list and a single lookup:

```ts
client.beta.models.list({ ...params });
// GET /v1/models -> BetaModelInfosPage

client.beta.models.retrieve(modelID, { ...params });
// GET /v1/models/{model_id} -> BetaModelInfo
```

He calls `list` to populate the dropdown and gets a `BetaModelInfosPage`. When he needs one model, he passes its ID as the first argument to `retrieve` and gets a `BetaModelInfo`. Here `client` is the SDK client and `params` stands for the request parameters.